A hook that relies on a plugin's local MCP server to check actions needed changing ahead of the update of 2026-12-08, if the organization turns off local MCP servers. Under that policy, the local servers of most plugins, though not all, stopped starting, and the Code session reported it. This was the change to plugins in Code sessions made by Claude Desktop v18.57950.1.